The chunking approach in Retrieval Augmented Generation (RAG) splits documents into smaller pieces and sends Claude only the relevant ones. It has four benefits. Claude can focus on only the most relevant content. The method scales up to very large documents. It works with multiple documents. And the smaller prompts it produces cost less and run faster.